**We've got our own design system. Am I right that Claude Data dashboards can use it, and do we get any say over how often they update?**

You're right, and you do get a say. Dashboards in Claude Data (formerly Claude Dashboards) can follow your organization's design system. For updates, you can set a refresh cadence, meaning how often the dashboard refreshes, and you can set it for each dashboard individually. Caching also lets dashboards load faster. Anthropic listed design systems and caching among the additions when Claude Data became generally available.